Someone types a display name into a WPF text box, and the developer of a language-practice app must hand that .NET text to a native function that expects a plain C++ character pointer.

The string conversion pattern in the Zoom plugin's UI Integration Guide for Zoom Video SDK Windows uses `msclr::interop::marshal_as`, available after including `<msclr\marshal_cppstd.h>`. It turns a managed `String^` into a `std::wstring` or a `std::string`, and `.c_str()` passes the result to native code:

```cpp
#include <msclr\marshal_cppstd.h>

void SetName(String^ name) {
    std::wstring nativeName = msclr::interop::marshal_as<std::wstring>(name);
    m_pNative->setName(nativeName.c_str());
}

void SetNameUtf8(String^ name) {
    std::string nativeName = msclr::interop::marshal_as<std::string>(name);
    m_pNative->setNameUtf8(nativeName.c_str());
}
```

The guide labels the `std::string` conversion as UTF-8. Both functions live in the C++/CLI wrapper, where `m_pNative` points to the wrapped native object.